**I've never used the Claude API. What's the minimum I need before I can send my first request?**

You need two things: an account and a credential. The account is a Claude Console account, which you create at https://platform.claude.com/. If you already have one, sign in to it. The credential can be either of these:

- a sign-in through `ant`, the command-line tool (CLI) for the Claude API
- an API key that you create

With those ready, pick how to send the request. cURL works from a terminal, the `ant` CLI has its own command for sending messages, and a short program built on an Anthropic SDK lets you call Claude from code. A single request by any of these routes gets you Claude's answer.